**Handling `session.status_terminated`**

`session.status_terminated` is an event type in the stream of a Claude Managed Agents session. The Claude Cookbook's Slack data analyst bot treats it as an unexpected end. Its Python event loop posts "Session terminated unexpectedly" to the Slack thread with a trace link built from the session ID, then returns. Because of that early return, no summary is posted and no files are uploaded.

```python
for ev in client.beta.sessions.events.stream(session_id):
    if ev.type == "session.status_terminated":
        trace = f"https://platform.claude.com/sessions/{session_id}"
        app.client.chat_postMessage(
            channel=channel,
            thread_ts=thread_ts,
            text=f"Session terminated unexpectedly. Trace: {trace}",
        )
        return
```